**After importing, I see one of my old WSL Code sessions on the new PC. So SSH and WSL sessions do transfer?**

What you see is only a copy of the conversation. A Claude Desktop on third-party (3P) export doesn't move Code sessions on an SSH host or in Windows Subsystem for Linux (WSL). The zip file can hold copies of their conversations, and if the import brings one in, it becomes a session on the new device. That session isn't connected to the host or to WSL. For organizations that use Amazon Bedrock, an SSH session can be continued on the new device by resuming the session that is saved on the host.